`anthropic.Anthropic()` is the constructor for the client in Anthropic's Python SDK. The Claude Cookbook guide on Contextual Retrieval, published September 13, 2024, creates this client first and uses it to generate contextual descriptions, the added context attached to each document chunk before embedding. The guide passes `api_key` explicitly, but the argument can be omitted: reading the key from the `ANTHROPIC_API_KEY` environment variable is the default.

```python
import os
import anthropic

client = anthropic.Anthropic(
    # This is the default and can be omitted
    api_key=os.getenv("ANTHROPIC_API_KEY"),
)
```